# What Tiers 2 to 5 leave behind: a comparison

The seven-tier access ladder in the custom-connector skill of the Claude for Manufacturing plugin describes the "repercussion" of landing on a tier, meaning the lasting burden of that route into a customer's system. The four middle tiers differ in what goes wrong and who carries it.

| Tier | Route | Repercussion |
|---|---|---|
| 2 | Community or third-party MCP server | You own it once it breaks, though you did not write it |
| 3 | Scoped custom wrapper over a documented API | You now maintain an integration |
| 4 | Read-only database view or replica | Silent schema changes, and possibly voided vendor support |
| 5 | Zapier or similar integration-platform (iPaaS) bridge | Unsuited to bulk history, and billed per record indefinitely |

At Tier 2 the ladder offers two responses: fork the server into the customer's control, or budget for the day the vendor changes its API and the maintainer has moved on. The customer should hear this before wiring, not after.

Tier 3 exposes you to vendor API version changes that come unannounced, and the wrapper's surface needs re-testing against them. Unless scope is held narrow, "an afternoon" becomes "a week".

Failure is quieter at Tier 4. After a vendor upgrade alters the schema, no error appears, and the query returns the wrong thing or nothing. Some ERP vendors also treat direct schema access as voiding support. Because that commercial risk belongs to the customer, the customer is asked to confirm their position instead of having it assumed.

Tier 5 is quick to stand up and fits event pushes such as "a work order was created", for systems that lack a reachable API but have a Zapier, Make or Workato integration. Bulk history belongs at Tier 7, the scheduled export, because a nightly export does for free what the bridge charges for by the record.